`client.beta.memory_stores.*` is the Anthropic SDK namespace for Memory Stores in Claude Managed Agents, which is in beta. Calls in this namespace are sent with the `agent-memory-2026-07-22` beta header, and the SDK sets it automatically. This differs from namespaces such as `client.beta.agents.*` and `client.beta.sessions.*`, where the automatic header is `managed-agents-2026-04-01`.